**Why to open an SSH session at the repository's top folder**

Starting a Claude Desktop SSH remote session at the top of a repository matters on Linux hosts that run the sandbox from the organization's policy. A session opened in a subfolder there can't complete Git commands, and a new session at the top is the remedy. This differs from an `unable to unlink old` message and from a read-only `allowedWorkspaceFolders` entry (`mode` set to `ro`), which are their own cases. The subfolder failure shows up as text like `Unable to create '<path>/.git/index.lock': Read-only file system`.